**`TaskStop` output (Python Agent SDK)**

`TaskStop`, the built-in tool for stopping a background task, returns a dict with four keys. `message` is a status message about the operation. `task_id` and `task_type` give the ID and the type of the task that was stopped. `command` carries the stopped task's command or description and can be `None`.

```python
{
    "message": str,
    "task_id": str,
    "task_type": str,
    "command": str | None,
}
```